**BillingMart: a billing workspace connected to Claude**

BillingMart is a plugin in the Claude marketplace. Its listing carries the summary line "BillingMart.com MCP Server- Invoice drafts, estimates, client lookup, expenses, and billing reports." An MCP server is a service that gives Claude a set of named tools to call. This one links Claude to the workspace that a user keeps in BillingMart, so billing and business records can be managed through requests written in natural language.

The listing names several key features. On the selling side, the server can create draft invoices and estimates, find clients, and review invoice statuses and payment records. It also covers the management of recurring billing. For day-to-day record keeping, it tracks three kinds of entry: time, expenses and mileage. On the reporting side, it gives access to accounts receivable (money that clients owe the business), accounts payable (money that the business owes others) and financial reports.

Two technical points in the listing describe how the server is built and how it can be tried. First, it runs on BillingMart's first-party API, meaning the interface that BillingMart itself provides. Second, it supports sandbox workspaces, which are meant for testing and do not affect live customers. Someone who wants to see how Claude handles a request for a draft estimate or a client lookup can therefore make that request in a sandbox workspace.